**Q: Does Asana have anything that tells me what to look at next?**

The feature for that is Asana Dash. As Asana's listing on the Claude Marketplace describes it, Dash surfaces priorities from four places: meetings, emails, tasks, and conversations. Its stated purpose is to let users know what needs their attention next. Asana is listed there as an agentic work management platform powered by Claude, and Dash is one of the capabilities the listing names, alongside AI Teammates, human-agent handoffs, AI automations, and built-in governance.